# Decision guide: which file can tighten a managed value in Claude Code?

Managed settings come from your organization and normally win over other scopes. For a few keys that restrict a session, Claude Code honors the restrictive value from a lower scope, but the accepted file differs by key. Start from the value you want.

**You want `disableClaudeAiConnectors` or `disableRemoteControl` set to `true`.** Pick whichever scope suits the audience, because `true` from any scope holds against a managed `false`. The `disableRemoteControl` exception requires Claude Code v2.1.339 or later.

**You want `remoteControlAtStartup` set to `false`.** Use a project file: the shared `.claude/settings.json` for the team, or `.claude/settings.local.json` for yourself in that project. Either is honored over a managed `true`. These files can't switch the key on, since Claude Code ignores a project or local `true`. A server-managed `true` is treated separately, under enabling Remote Control for all sessions.

**You want `crossSessionInbound` set to `hold` or `refuse`.** Use `.claude/settings.local.json`. From there the value wins over a managed, `--settings` or user value that lets more messages through.

**You want stricter prompting, sandbox or auto mode keys.** Use `~/.claude/settings.json` for all your projects, or `--settings` for one session.

| Key | Your value | Managed value it beats | Version |
| :- | :- | :- | :- |
| `permissions.denyInsteadOfPrompting` | `true` | `false` | v2.1.319 or later |
| `sandbox.filesystem.disabled` | `false` | `true` | v2.1.359 or later |
| `sandbox.network.strictAllowlist` | `true` | `false` | |
| `autoMode.classifyAllShell` | `true` | `false` | |